A developer at a small insurance broker has been asked to let support staff view a customer's screen through Zoom, and she wants one short document listing the calls she can make. The partner-built Zoom plugin in Anthropic's knowledge-work-plugins GitHub repository has one. The plugin is a Claude plugin for planning, building and debugging Zoom integrations, and its cobrowse-sdk skill includes an API reference at `partner-built/zoom-plugin/skills/cobrowse-sdk/references/api-official.md`.

That file documents four parts of the Zoom Cobrowse SDK: initialization with `new ZoomCobrowse(config)`, the config options such as `sdkKey` and `token`, the methods `startSession()`, `endSession()`, `pause()` and `resume()`, and the events from `sessionStarted` to `error`. It also points to Zoom's own SDK reference at https://developers.zoom.us/docs/cobrowse-sdk/sdk-reference/.